A house painter wants a before-and-after post but has sent only the photo of the finished wall. The worked example for the social-content-engine skill, in Anthropic's small-business plugin, catches this kind of gap with a slot inventory, a check of a template's image slots against the photos supplied. It happens before generation. When slots outnumber photos, Claude asks the owner how to proceed. In the sample run for Okonkwo Mechanical, it says:

```
The before-and-after template has 2 image slots — Before_Image and
After_Image. You sent me one photo (kirby_after.jpg). How should I fill
Before_Image?

  1. You send me the before photo
  2. Switch to a single-image template for this post
```

The example explains why the check matters: without it, the second slot would have rendered a stock landscape and the post would have looked finished.